Tomás administers Microsoft 365 for a publishing house that already tags items with Purview labels. He had told Claude Desktop to skip items with one label, yet on an old test laptop labeled files were blocked and labeled email still came through.

The setting involved is `sensitivityLabels`, placed on a Microsoft 365 entry of the managed configuration key `managedMcpServers`, the list of MCP servers that an organization manages. Claude Desktop v5.11492.0 (2026-11-12) documented it. It blocked Outlook email, plus Word, Excel, PowerPoint, PDF and MP4 files in OneDrive and SharePoint, when they carried the Purview labels that the administrator listed.

The laptop's behavior came from its version. Releases before 5.1231.0 blocked only files, or nothing at all. Tomás needed to update devices first and rely on the label list only afterward.